**Finding which GitHub repositories a Claude Tag Bundle opens to Claude**

To see the GitHub repositories that Claude can write to or only read through one Claude Tag Bundle, an organization sends a GET request to `/v1/organizations/claude_tag/bundles/{bundle_id}/repositories`. Names come back as they currently stand. The list has two exclusions, because grants on a personal account's repositories are not returned, and neither is any access that Claude's GitHub App is presently unable to use. This beta Claude API endpoint is called Get Bundle Repositories.